**As an org admin, can I stop Claude from fetching web pages for everyone? What happens to code that still uses the tool?**

You can, as of October 20, 2026: turn off web fetch on the **Capabilities** page of the Claude Console (https://platform.claude.com/settings/capabilities). The effect depends on where the tool is used.

A Messages API request that includes the web fetch tool fails with a 400 error. In a Claude Managed Agents session, `web_fetch` calls instead return an error result to the agent.

If a full shutoff is more than you want, leave web fetch on and set allowed or blocked domains for it on the same page.